**I'm poking around Anthropic's financial-services repo. What does the earnings command in the equity research plugin actually do?**

It analyzes a company's quarterly earnings and produces a professional equity research earnings update report. The command is defined in Anthropic's GitHub repository anthropics/financial-services, at `plugins/vertical-plugins/equity-research/commands/earnings.md`, as part of the equity-research vertical plugin. Its front matter reads:

```
description: Analyze quarterly earnings and create an earnings update report
argument-hint: "[company name or ticker] [quarter, e.g. Q3 2024]"
```

The argument hint shows the two things to supply: the company, by name or ticker, and the quarter. The repository's README states that its agents draft analyst work product for review by a qualified professional and that nothing in it constitutes investment advice.